**Wrong port, wrong role: what to fix before turning on verdict checks**

A server listening on a port other than 443, sitting on a private host, or answering through a redirect doesn't qualify to return allow or deny verdicts to Claude. A qualifying AI security server takes verdict requests at a publicly routable `https://` address directly. The person doing the configuration also matters: an **Admin** lacks `organization:manage` in claude.ai, so an **Owner** or **Primary owner** has to do it. Both conditions apply before Inference hooks can be set up in a Claude Enterprise organization.